Accounts manager Nadia skims the busy outage channel several times a day, afraid of missing anything that touches invoices. She'd rather be told.

Claude Tag, Claude working inside Slack channels, can follow another public channel or a thread in one, provided Claude is a member of that channel. Nadia types in her team's channel:

```
@Claude follow #incidents and tell me here if anything mentions billing
```

Claude reads new messages in `#incidents` and acts in the conversation where she asked, without posting in the followed channel. It doesn't receive those messages while her conversation includes guests or is shared with another organization.

When the watch no longer matters, she asks Claude to stop following. A follow set up from a thread also ends once that thread goes 7 days without a new message.